**Image limits to use in coordinate math**

The image limits for Claude Opus 5.6 are 2,576 pixels on the long edge and 4,784 visual tokens, and these are the values that coordinate-rescaling code has to use. Claude Opus 4.6, 4.5 and 4.1 have lower ones: 1,568 pixels and 1,568 visual tokens. If migrated code rescales point or bounding-box coordinates and still assumes the lower pair, it can produce wrong coordinates. The higher limits come with high-resolution image support, which is automatic on Claude Opus 5.6.